**Walkthrough: one task through Garner Health's Claude Code workflow**

This walkthrough follows a task through the standardized development lifecycle at Garner Health, as described in August 2026 by Anthropic and by Evan Magnussen, Garner's platform engineering manager. The session runs in Claude Code's auto mode, where a classifier judges each action and blocks potentially harmful ones in place of per-command approval prompts.

1. **Pickup.** The agent takes the task.
2. **Exploration.** It looks through the context available to it.
3. **Recording.** It commits context files to the repository.
4. **Antagonistic research.** Under this label, which is Magnussen's own, the agent pressure-tests the assumptions it has made.
5. **Implementation.** With that research done, the agent moves on to implementing the task.

Suppose the agent finds during the work that it needs a piece of context it cannot locate by itself. That is the one condition under which the lifecycle has it pause for a human.

Now suppose the agent, in one of Magnussen's sessions, tries to send a Slack message or an email. Auto mode does not approve it, because he configured it to withhold approval from actions that communicate with other people. This was his single change to a classifier that otherwise needed little tuning out of the box. "I personally don't like Claude to just act on my behalf when I'm communicating with another person," he explained. Anthropic pointed out the parallel with Kai Zhou, a staff software engineer at Nuro, who returns to interactive mode whenever his work touches other teams.